**Worked example: setting up web tools for a Managed Agents agent in the Claude Console**

A developer builds a literature-scanning agent in the Claude Console and wants to shape `web_search` and `web_fetch`, the web tools of `agent_toolset_20260401`.

The agent form has allow-list and block-list controls for both tools. She uses them to limit search to `docs.example.com` and `arxiv.org`, and to block `ads.example.com` for fetch. Two further settings are made in the agent's **Raw** view: `user_location` for search and `max_content_tokens` for fetch. After she adds them, the toolset reads:

```json
{
  "type": "agent_toolset_20260401",
  "default_config": { "permission_policy": { "type": "auto" } },
  "configs": [
    { "type": "web_search", "name": "web_search", "enabled": true,
      "allowed_domains": ["docs.example.com", "arxiv.org"],
      "user_location": { "type": "approximate", "country": "US", "timezone": "America/Los_Angeles" } },
    { "type": "web_fetch", "name": "web_fetch", "enabled": true,
      "blocked_domains": ["ads.example.com"],
      "max_content_tokens": 50000 }
  ]
}
```

In a test session, the two filters show up differently. Searches return results from the two allowed domains, with no sign that others were omitted. A fetch of a page on `ads.example.com` is visible as a failure: the `agent.tool_result` event carries `is_error: true`, and the content names `url_not_allowed`.

A week later every search call returns an error result, although the configuration has not changed and sessions continue to run. The cause is at `https://platform.claude.com/settings/capabilities`, where an admin has switched web search off. The organization's settings on that Capabilities page apply to Managed Agents sessions too.